**My teammate says adding a second Claude model to our app is the biggest money saver. What setups has Anthropic actually measured, and can I see them explained?**

Anthropic measured a second model in two shapes: the advisor pattern and the orchestrator pattern. Its webinar "Building on the Claude Platform" walks through both: https://www.anthropic.com/webinars/building-on-the-claude-platform-claude-fable-5-and-model-orchestration-patterns

Your teammate's ranking is off, though. Prompt caching was usually the largest lever in Anthropic's measurements, while multimodel levers are narrower and count as tradeoffs. In one orchestrator test on Claude Managed Agents, Claude Opus 5.5 at `medium` effort had Claude Haiku 5.5 subagents at `medium` and no added prompt. On 134 coding tasks, that setup cost 30% less than Claude Opus 5.5 alone at `medium` and passed 3.3 percentage points fewer attempts.